**Limiting a review rule to one part of a repository**

Some rules make sense for only one folder of a codebase. When Claude reviews GitHub pull requests, a rule can be confined to the files under a single path by writing it in a guidance file placed inside that subdirectory. This works because Code Review for Claude Code, offered on Team and Enterprise plans, reads CLAUDE.md files at each level of the directory hierarchy and scopes a subdirectory's CLAUDE.md to that path alone.